# Worked example: a live status check beside a slow job in the Claude Messages API

A user asks an agent to run a long export through one of the application's own client tools and, meanwhile, to fetch the newest content of a status page whose URL is in the message. The application calls `POST /v1/messages` with these entries in `tools`, next to its export tool:

```json
[
  {"type": "web_fetch_20260318", "name": "web_fetch", "use_cache": false},
  {"type": "wait_20261101", "name": "wait", "max_wait_seconds": 300}
]
```

**The URL.** No `url_sources` object is set, so every source contributes fetchable URLs, including the user's message. To narrow the set, the application would add `url_sources` with its fields `client_tool_results`, `server_tool_results` and `user_input`.

**The cache.** A false `use_cache` skips cached content and fetches fresh content. That is justified here, because the user explicitly asked for the newest content and the page changes rapidly. Outside those two situations the field should not be false. It exists on `web_fetch_20260309` and `web_fetch_20260318`.

**The wait.** Suppose the export's `tool_result` has `status` `running` and the model, having nothing else to do, calls `wait`. The API does not wait, so the application holds its next request until the export result is ready, any `timeout_seconds` in the `wait` input has passed, or its own 300 seconds are up. The API does not enforce that limit.

**The next request.** If the export has finished, the request contains two `tool_result` blocks. One answers the `wait` call, and the other delivers the export result under the export call's `tool_use_id`.